The email-sequence skill in Anthropic's Marketing plugin covers the case where no tools are connected. It tells Claude to deliver all email content in copy-paste-ready format and to include a setup checklist that the user can follow in any email platform. The five steps are to create the automation or flow, set the enrollment trigger, add each email with the specified delays, configure branching and exit conditions, and set up tracking for the recommended metrics.